**A project in the path for Google Cloud review case requests**

Requesting compliance review cases through Google Cloud (Anthropic managed) means putting the project into the URL, here through the variable `ANTHROPIC_GOOGLE_CLOUD_PROJECT`. The address has `/v1/` twice: once before `projects`, and again after `locations/global/claudeOrganization/invoke`. A GET request to this full address on `claude.googleapis.com` reaches the beta List Review Cases endpoint.

```bash
curl https://claude.googleapis.com/v1/projects/$ANTHROPIC_GOOGLE_CLOUD_PROJECT/locations/global/claudeOrganization/invoke/v1/compliance/review/cases \
    -H 'anthropic-version: 2026-10-21' \
    -H "Authorization: Bearer $(gcloud auth application-default print-access-token)"
```